**Briefing: the KoalaFix plugin in the Claude marketplace**

KoalaFix is a plugin listed in the Claude marketplace on claude.com, at claude.com/marketplace/plugins/koalafix. Under the heading "What's included," the listing names two skills. One shares the plugin's name and is called "koalafix"; the other is called "start".

The "koalafix" skill provides the team's shared memory in KoalaFix. According to the listing, that memory holds four kinds of content: facts, decisions, conventions, and who is working on what. Each item comes with a record of who checked it and when, so an entry carries both a person and a time alongside its content.

The "start" skill handles the first contact with the product. The listing says that it connects KoalaFix and shows what KoalaFix does, in about a minute. Its description names the moments it is meant for, among them the point at which a user has just added or installed KoalaFix, and a user's question about how to start, set up, connect or sign in to KoalaFix.

The two skills therefore cover different jobs. Getting connected and seeing what KoalaFix does is the job of "start", while the team's stored knowledge, with its checker and date on each item, belongs to "koalafix".